An agent built on the Claude API sometimes has to run shell commands, such as a `grep` over project files. Claude can write those commands, while running them is the job of the developer's application, known as the harness. The Anthropic-provided tool for this arrangement is bash. Because execution falls to the developer, bash is classed as client-side, and a reference implementation is available from Anthropic.